**Worked example: approving a restock in the ACME merchant portal**

The retail demo in Anthropic's anthropics/commerce-agents repository gives the merchant a portal that shows a morning digest, stages restocks, listing fixes and promotions, and applies them from a preview card. Staging means that a change is prepared for review before it goes live. The README's five sample portal turns show this flow, and `scripts/smoke_chat.py --vertical retail --merchant` runs them.

1. "What needs my attention this morning?"
2. The merchant asks to restock the ocean wall decals with enough to cover the next month at the current pace, and to fix that listing's description, ending with "Show me both before anything goes live."
3. "Looks right — approve the restock." This turn applies nothing until the change is approved on its card.
4. After the approval, the merchant asks whether the under-the-sea line is really outperforming the rest of the store this month.
5. Also after the approval, the merchant asks why sales moved over the last two weeks, which category or listings drove it, and by how much.

Turn 3 reflects the default: only the button on the preview card applies a staged change. Setting `MERCHANT_REQUIRE_HOST_APPROVAL=0` changes this, so that an approval given in chat applies it.

An applied change is written back to the catalog by `MockRetailMerchant`, the `MerchantBackend` defined in `api/mock_merchant.py`. That catalog is the same one behind `MockRetail`, the `StorefrontBackend` in `api/mock_retail.py`. The merchant backend's `execute_analysis_query` serves the analysis delegate from a read-only SQLite view of that same state.